Couples plan weddings over many months in an event-planning app that runs on Claude in Microsoft Foundry with message threads. The product manager wants the history condensed at a moment the app picks, such as right after a venue is booked.

Choosing that moment is the job of on-demand compaction (beta on select models, header `compact-2026-09-04`), where the application sends the `compaction` parameter and receives a summary block. It doesn't work with message threads.

A thread can still be compacted another way. On Claude in Microsoft Foundry, the Claude API, and Claude Platform on AWS, a thread accepts one form of threshold compaction, which is compaction at a token threshold. The team therefore has a choice: stay on threads and use that form, or send the conversation in `messages` without threads and request a summary after whichever completed turn it prefers.